After a merger, a grocery-delivery company has inherited two Claude integrations. The substitution-suggestion service runs on Amazon Bedrock, and the driver help bot runs on Claude Models on Google Cloud (Google managed). A developer is asked to find out whom to contact about zero retention with company-owned storage for each.

The offering is Enterprise Frontier Safeguards (EFS), a beta that provides Zero Data Retention (ZDR) to eligible organizations that use Claude's most capable models. The contact depends on the platform. On Amazon Bedrock, access to EFS comes through AWS. On Claude Models on Google Cloud (Google managed), access comes through the customer's Anthropic account team. The developer therefore opens two conversations: one with AWS about the substitution service, and one with the Anthropic account team about the driver help bot.